**Q: I noticed a `caller` field on some tool use blocks in the Claude beta Messages API. What is it telling me?**

It identifies which party invoked the tool call. There are two possibilities: the model made the call directly, or a server tool made it on the model's behalf. The field's type is `BetaToolUseCaller`, and it is optional, so code that reads these blocks should allow for its absence. `BetaComputerCursorPositionToolUseBlock`, the block for the computer toolset's `cursor_position` tool, is one place where it appears. The same optional field is defined on other tool use blocks, including `BetaComputerDoubleClickToolUseBlock` and the browser toolset's `BetaBrowserCloseTabToolUseBlock`.